**Q: We've got Zoom Virtual Agent running on our site and I always figured `endChat` was the final thing in its lifecycle. Is there anything after that?**

There is. In the web lifecycle from the virtual-agent skill of the Zoom plugin for Claude, `endChat` is one of the control calls in step 4, alongside `open`, `close`, `show` and `hide`. An optional step 5 refreshes user variables with `updateUserContext()`. The last step, step 6, is to remove event listeners during page teardown. It pairs with step 3, where listeners are registered, so a listener added for an event such as `engagement_started` or `engagement_ended` is removed when the page is torn down.